**Database restore on a self-hosted Claude Managed Agents server**

A database restore on a self-hosted Claude Managed Agents server undoes every pause, forced stop, archive, and delete that came after the backup. An agent that you paused after the backup is therefore no longer paused once the restored database is in use. Keep sandboxes from starting until you have repeated each of those actions. Before you begin, get an administrator's credential and a terminal that is set up the same way as for pausing an agent.